After rolling out Claude Code settings from the Enterprise Admin Console, Jun has been keeping a spreadsheet and messaging each developer to ask whether the settings arrived. Half of them haven't answered.

The console can show this directly. Jun goes to **Organization settings**, opens the **Telemetry & updates** page under **Desktop 3P**, and turns on the **Report desktop usage to this organization** switch. While it's on, the console shows Claude Code settings downloads on the Claude Code page and in the Team table on the Desktop usage page.

The switch has a second effect that Jun should know before turning it on: it also makes users' Claude Desktop apps report session, token, and estimated-cost counts to Anthropic.